**Checking a Slack channel before choosing how Claude participates**

Three questions rule out per-message thread sessions for a Slack channel. Has Claude never been used there, including in a channel that your own request is setting up? Was it started from a parent channel, making it a code channel? Is it shared across workspaces or with another organization? A yes to any of them means that the `thread` reply mode is unavailable. Even with three noes, your organization might lack `thread`. The mode that keeps Claude reading, `always_awake`, might likewise be missing in a particular channel. These limits apply to the beta Claude Tag API, which is for Claude Enterprise organizations only.